Every time the parking-garage assistant loses its occupancy feed, the developer's first move is to issue a new token, and it never helps. The assistant is a Claude Managed Agents (beta) agent, the feed is a Model Context Protocol (MCP) server, and the logged `session.error` events have the type `mcp_connection_failed_error`. That type does not describe a credential problem. It is reported when the server could not be reached because of a network error, a timeout or an HTTP failure unrelated to authentication.

One more cause produces the same type: an organization admin has turned off the MCP connector in the Claude Console, a setting not available on Amazon Bedrock. The developer should therefore check the feed's availability and ask whether that setting changed. Rejected or missing credentials appear separately, as `mcp_authentication_failed_error`.